**If we replace our old workspace keys with service account keys, what changes in Claude's usage analytics?**

The `actor` field, which records who a request is attributed to, changes. In the Usage and Cost Analytics API (beta), a workspace key (legacy) isn't linked to any identity, so the key itself shows up as the actor. A service account key acts as the service account it's linked to, and that account becomes the actor. Personal keys behave the same way with their linked user.

`api_key_id` stays useful throughout, because it holds the ID of the key for all three kinds. To watch the migration in a Claude Console organization, group by both dimensions:

```text
group_by[]=actor&group_by[]=api_key_id
```